The Claude Code harness, meaning the ecosystem built around the model, consists of five extension points: CLAUDE.md files, hooks, skills, plugins and MCP servers. Each serves a different function. Two further capabilities, LSP (language server protocol) integrations and subagents, round out the setup. In its May 14, 2026 article on large codebases, Anthropic says the order of construction matters because every layer builds on the one before it, and it places CLAUDE.md files first.